At a meal-kit delivery company, every infrastructure change goes through peer review, and the reviewer wants a list of what each new cloud role can do. The developer has started drafting that list by hand from memory.

The list already exists. The team is setting up customer-owned storage on Amazon S3, the part of Enterprise Frontier Safeguards (in beta) that keeps a workspace's Sealed Safety Data in a bucket in the company's own cloud account. The **Create in AWS** step in the Claude Console supplies either a CloudFormation template or a Terraform file, and that file spells out each role's full policy, with every action and every condition. It should be reviewed before it is run, so the developer can hand the reviewer the file itself and run it once the review is done.